For her math tutoring app, Mei configured the beta Claude Messages API to drop Claude's reasoning from older turns. In a few long proof sessions she would rather retain the reasoning from every turn, and her workaround is to pass an absurdly large turn count.

No inflated number is needed. The `clear_thinking_20251015` edit, an entry in `context_management.edits`, has a `keep` field for the number of most recent assistant turns whose thinking blocks are kept; older turns have their thinking blocks removed. Besides a `thinking_turns` object with a numeric `value`, `keep` accepts the string `"all"` or the object `{"type": "all"}`.

```json
{
  "context_management": {
    "edits": [
      {"type": "clear_thinking_20251015", "keep": "all"}
    ]
  }
}
```

The object spelling is `"keep": {"type": "all"}`. For ordinary sessions Mei goes back to a count, such as `"keep": {"type": "thinking_turns", "value": 2}`.